At a small architecture practice, the senior partner always speaks first when interviewers meet to discuss a candidate, and everyone else's opinion drifts toward hers. The meeting then runs long on points nobody disputes. The interview guide recommended by the job-post-builder skill in Anthropic's small-business plugin ends with a Debrief Guide, a short set of instructions for running this post-interview discussion. Three of its instructions apply here. Each interviewer shares their scores before discussion begins, which avoids anchoring. Debrief time goes to the competencies where scores diverged. Any disqualifying signals are identified separately from the overall score. The practice would therefore collect every interviewer's numbers first, including the senior partner's, and then spend the meeting on the competencies where those numbers differ.